Safety Correspondence is a data category in Enterprise Frontier Safeguards (EFS), which is in beta. It is made up of Safety Cases, Safety Notices, and the Safety Case Responses that the customer provides. It never includes prompts and responses. The customer's team reviews the Safety Cases. Safety Correspondence can be stored in a customer-owned bucket, which is a bucket in the customer's own cloud account.